An admin reviewing how often a particular Claude Enterprise member has asked for more usage can narrow the organization's spend limit increase requests with `actor_ids[]`, then by outcome with `status[]` (`pending`, `approved`, or `denied`). The newest requests come first. People who have left the organization do not show up, because requests from former members are excluded. The lookup needs `read:spend_limits` on an Enterprise Admin API key and goes to `GET /v1/organizations/spend_limit_increase_requests` in the Spend Limits API, which Claude Console organizations cannot use.